A legal operations manager is rolling out several of Anthropic's legal plugins to different teams. She wants to know whether the company's chat tool and shared file storage will be reachable from each one, whichever practice area a team works in.

In Claude for Legal, two connectors ship with all 12 plugins: Slack and Google Drive (`gdrive`). A connector is an MCP server that links Claude to an outside system, and each plugin lists its default connectors in a file named `.mcp.json`. CONNECTORS.md in the anthropics/claude-for-legal repository shows these two as the only ones present in every plugin; the other connectors in its table ship with between one and four plugins.

To confirm what a particular plugin includes, she should open the `.mcp.json` in that plugin's directory, which CONNECTORS.md names as the authoritative list.